Noor works on a Windows laptop at an architecture firm and wants Claude Code to tidy some scripts that live on a network share. A colleague suggests switching on an old Windows web-folder service and letting the assistant reach any path beginning with two backslashes.

Anthropic recommends against both steps. When Claude Code runs on Windows, users should not enable WebDAV, and should not allow Claude Code to access paths such as `\\*` that may contain WebDAV subdirectories. The risk is specific: with WebDAV enabled, Claude Code may be able to trigger network requests to remote hosts, bypassing the permission system that normally governs what Claude can do without asking.

Microsoft itself has deprecated WebDAV due to security risks. Noor should leave the service off and decline any broad access to `\\*` paths in her Claude Code setup.